Dmitri, a freelance web designer, starts Claude Code one morning and is met by a dialog telling him that `~/.claude.json`, a Claude Code file in his home folder, is damaged. His first instinct is to open the file in a text editor and try to repair it by hand, which he doesn't feel confident doing.

He may not need to. Claude Code 2.1.361, released on January 6, 2027, added an option to restore a backup directly from the dialog that appears when `~/.claude.json` is damaged. Dmitri chooses that option in the dialog instead of editing the file himself.

If his dialog shows no such choice, the installed version is worth checking, because the option arrived in 2.1.361. This command prints it:

```
claude --version
```